**Cleaning up a failed unlink two days later**

When a Linked billing unlink failed with `503` two days ago, calling the unlink endpoint again is no longer a fix. Repeating with backoff works only within a day of the first request, and it also ends any connection the customer has made since. A later repeat doesn't revoke what remains of the connections that the failed request ended, so they can keep OAuth tokens or billing access. What works at any time, and spares a newer connection, is one revocation request per `connection_id` you had stored before the failure. Claude Platform OAuth is in beta and can change.